Web search and clean extraction of web pages are the two capabilities that one Claude marketplace plugin supplies through an MCP server that the provider hosts itself. The same plugin bundles skills aimed at everyday web research and at multi-source research that comes back with citations. That plugin is Keenable, and the hosted server it relies on is Keenable's own.